Clearing tool uses or clearing thinking from a Claude API conversation is expressed in Java as an edit strategy. The Java SDK has `BetaClearToolUses20250919Edit` for the first and `BetaClearThinking20251015Edit` for the second. Either one belongs to context editing, which is set on the request with `.contextManagement(BetaContextManagementConfig.builder()...)`. Because the feature is in beta, use the `MessageCreateParams` from `com.anthropic.models.beta.messages` and send it with `client.beta().messages()`.